Priya runs IT for a logistics company whose developers use Claude Code with the company's cloud provider. She has just set up in-app sign-in, where Claude Code itself signs the developer in to Google Cloud or Microsoft Foundry. Her first tester says "it seems to work," and she wants something firmer than that before she tells the whole team.

The check is built into Claude Code. Priya asks the developer to run this command in a session:

```
/status
```

Then they look for the row that matches the provider. In-app Google sign-in and in-app Workforce Identity sign-in both appear in the **Google Cloud sign-in** row. In-app Entra ID sign-in appears in the **Microsoft Foundry sign-in** row. A successful in-app sign-in shows `signed in` in that row.